**Preventing `/ship` from pushing branches**

Claude Code's `/ship` can push your branch as you when it opens a pull request, and an organization may want to prevent that. Doing so has a side effect: the watch, where Claude keeps checking the pull request and pushing fixes, won't start. A rule that only asks isn't enough, because `/ship` can still commit and push without that prompt. What works is a deny rule in managed settings, for example `Bash(git push *)`.